`Type` on `ToolSearchToolRegex20251119` is a property that the caller has to assign explicitly. The class defines tool search, a non-beta Claude API feature, in the Anthropic C# SDK. The value comes from `ToolSearchToolRegex20251119Type`, whose member repeats the class name. The finished object is wrapped in a `ToolUnion` and used with `client.Messages.*`.

```csharp
new ToolUnion(new ToolSearchToolRegex20251119
{
    Type = ToolSearchToolRegex20251119Type.ToolSearchToolRegex20251119,
})
```